# Implementing Zoom RTMS when no SDK fits

A developer whose language has no SDK support, who has custom protocol requirements, or who wants to learn how the protocol works underneath can implement Zoom RTMS directly over raw WebSockets. RTMS is the Zoom protocol that streams media such as audio and transcripts to an app. A complete SDK-free implementation for those three cases is provided at `partner-built/zoom-plugin/skills/rtms/examples/manual-websocket.md` in anthropics/knowledge-work-plugins, as part of the Zoom plugin's RTMS skill.